Growth marketers who can build products to help them hit their targets, in addition to executing campaigns, start to resemble another role. That is the basis for one practitioner's view that growth marketing is heading toward being "almost like a product manager." The opinion belongs to Anthropic growth marketer Austin Lau, who built a Figma plugin and a Google Ads copy workflow with Claude Code and was quoted on the subject in an article Anthropic published on January 26, 2026.